# Questions and answers on nested paths in the `anthropic_beta_deployment` schema

The Anthropic Terraform provider (public beta) offers a data source named `anthropic_beta_deployment` for reading a Claude Managed Agents deployment, meaning a configured instance of an agent. Its read-only attributes nest named variants, and some paths repeat a word.

**Why does `error` appear twice in `paused_reason.error.error`?**
The first `error` is a variant of `paused_reason`, the attribute that explains a pause. Inside it is a nested attribute, also called `error`, that holds the failed run's error. The sibling variant, `paused_reason.manual`, has no attributes listed.

**How many kinds of error can that path name?**
It has 14 variants. Grouped by subject, they are `agent_archived_error`; `environment_archived_error` and `environment_not_found_error`; `file_not_found_error`; `mcp_egress_blocked_error`; `memory_store_archived_error`; `organization_disabled_error`; `self_hosted_resources_unsupported_error`; `session_resource_not_found_error`; `skill_not_found_error`; `vault_archived_error` and `vault_not_found_error`; `workspace_archived_error`; and `unknown_error`.

**Does another path repeat a word in the same way?**
Yes. Initial events are sent to each session immediately after creation, and a text content block in an initial user message sits at `initial_events.user_message.content.text`. Its only attribute is a read-only String named `text`, holding the text content, so the full path ends in `text.text`.

**Which variants does `resources` have?**
The list has three: `file`, `github_repository` and `memory_store`. They describe the resources attached to sessions created from the deployment.

**Does `resources` return everything that was supplied?**
No. It echoes the input with write-only credentials left out.